Priya is wiring a fitness studio's class calendar to its video meetings. Her very first request for a login token is rejected, before she has touched a single meeting.

The first step of the REST API runbook in the partner-built Zoom plugin, found in Anthropic's knowledge-work-plugins repository, covers this. According to the runbook, a wrong OAuth flow or a wrong token endpoint causes immediate auth failures. An OAuth flow is the procedure by which an app obtains its access token.

She has two things to confirm. One is that she chose the OAuth flow that matches her use case, from S2S, User, PKCE or Device. The other is that her token request goes to the Zoom token URL:

```
https://zoom.us/oauth/token
```

A mistake in either one would explain a failure at the first call.